Reaching Claude API version `2026-10-21` from PHP means installing version 1.0.0 of Anthropic's SDK, the earliest release that sends requests with it. A plain `composer update` is not the tool for this, as it never steps outside the project's present version constraint. The command that performs the upgrade is:

```bash
composer require "anthropic-ai/sdk"
```

Leave the SDK version unchanged for Amazon Bedrock calls to Claude 4.6 or lower models.